Rosa, a freelance web developer, pays for Claude Pro and runs Claude Code with that same account on weekends. At her weekday job, her team calls the Anthropic API. She wants to read how Anthropic treats personal data when it trains models, and she isn't sure whether one explanation covers both situations.

It doesn't. Anthropic's Privacy Center article "How Do You Use Personal Data in Model Training?" is about consumer products such as Claude Free, Pro and Max, and it also applies when accounts on those plans use Claude Code. Rosa's weekend coding therefore falls under it, because Claude Code is running on her Pro account. Her weekday work is a different case: commercial products such as Claude for Work and the Anthropic API are covered by a separate Privacy Center article, which is the one to read for her team's API use.